An expense line gets a sentence of its own in the monthly summary when it shifted over 10% month over month or sits outside its normal range. Ahead of those key expenses come a single-sentence headline, the drivers of revenue (with products, services or customers named where the data is concentrated), and gross margin's direction with its chief cause. After them, net income is compared with the prior month, the owner is asked about a target, and a watch list gives 1–3 items for next month. These six parts make up the P&L narrative in Anthropic's month-end-prep skill (Small Business plugin).